**When your server expects the token endpoint as the audience**

Some authorization servers require the token endpoint URL as a token's audience. Claude Tag supports this by using the endpoint address in its stored form, where the console lowercases the host, removes a bare trailing slash, and leaves the rest unchanged. Otherwise the identity token's audience is the server's issuer identifier, such as `https://auth.example.com`, an HTTPS URL sharing the token endpoint's host. The choice is made with the **Issuer URL** field: blank gives the first behavior, filled in gives the second.